Descript compared people who use Underlord, its Claude-powered video editing agent, with people who do not. It reported that agent users exported at an 8.6% higher rate than non-agent users, a figure also given in rounded form as 9%. Agent users made nearly 50% more edits per export as well. The claude.com case study on Descript read these numbers as suggesting that Underlord deepens the creative process rather than replacing it.